**Why a competitive deck starts with questions**

A 5-slide market map and a 20-slide peer benchmarking deck can both be requested as "competitive analysis", although their shapes have little in common. Guessing which one the user means is therefore ruled out. Claude is instructed to put its scoping questions to the user first, ahead of research and slide-building, through the `ask_user_question` tool. That tool accepts up to 4 questions, so a single round is the aim when it is feasible. The instruction forms Phase 1 of Anthropic's `competitive-analysis` skill in the anthropics/financial-services repository.